A research operations lead at an asset manager wants a checklist of the saved data that an AI-written company preview is calculated from, so that his team knows what to look at when a figure is questioned. In the earnings-preview-single skill of the S&P Global plugin, in Anthropic's financial-services repository, Phase 6 (verification and calculations) begins by reading ten intermediate files back into context. The skill works from these files because conversation context may have been compressed. They all sit in one directory and are read with bash `cat`:

```bash
cat /tmp/earnings-preview/company-info.txt
cat /tmp/earnings-preview/transcript-extracts.txt
cat /tmp/earnings-preview/financials.csv
cat /tmp/earnings-preview/segments.csv
cat /tmp/earnings-preview/prices.csv
cat /tmp/earnings-preview/peer-eps.csv
cat /tmp/earnings-preview/peer-market-caps.csv
cat /tmp/earnings-preview/consensus-eps.csv
cat /tmp/earnings-preview/kensho-findings.txt
cat /tmp/earnings-preview/earnings-dates.csv
```

Derived metrics such as margins, growth rates and price-to-earnings ratios are calculated only after these ten are read.